An IT administrator at a furniture maker notices that staff approve one save of a catalog deck and then stop seeing prompts for the rest of that task. She wants that shortcut gone. In Claude Desktop on third-party (3P), the shortcut is **Allow for this task**, available in 20.3155.0 or later when Claude asks to create, save, or upload a file to a design or deck in a task. Once it is chosen, Claude doesn't ask again in that task for the same kind of change, within some limits.

To remove the choice, she sets this key:

```json
{
  "mcpPersistentAlwaysAllowEnabled": false
}
```

The setting has a second effect that her developers will notice. With `mcpPersistentAlwaysAllowEnabled` set to `false`, Claude Desktop offers **Allow for this session** instead of **Always allow** in Code.